**Q: So we're building a few different tools on Claude, and I'm trying to figure out where prompt caching is worth the bother. What kinds of apps get the most out of it?**

Look for tools that send the same content to Claude again soon. Prompt caching saves Claude's processing work on your input and reuses it, and it is particularly valuable where users do one of these things within a short timeframe:

- They frequently reference the same documents.
- They continue conversations, where earlier messages are sent again with each follow-up.
- They iterate on similar prompts.

Those requests run faster and cost less for the reused processing. Only content that matches exactly is reused, and timing matters: the Claude Academy course "Claude with Google Cloud's Vertex AI" says the cache only lives for 5 minutes.